**I'm about to try the code-modernization plugin in Claude Code on an old system of ours, and I'd like to see progress without scrolling back through the whole conversation. Is there any kind of dashboard?**

There is a live progress pane. The code-modernization plugin, in the GitHub repository anthropics/claude-plugins-official, can draw it beside the transcript while the plugin's commands run, and it works for a system written in any language. The pane shows a map of the code, the steps that are done, each module and how far it has come, and the next command to run. It is in early access: it depends on Claude Code's function hooks, which are off by default, so start Claude Code with the flag:

```sh
CLAUDE_CODE_ENABLE_FUNCTION_HOOKS=1 claude
```